**How Claude Tag bills on Claude Enterprise**

Claude Tag is Claude in Slack, currently in beta. On Claude Enterprise, its work in channels bills to the organization's usage balance and not to individual seats, so per-user and group spend limits do not cap it. Admins set the Claude Tag spend limit, along with optional per-channel limits, at claude.ai/admin-settings/usage/claude-tag. Direct messages are the exception: a DM with Claude Tag bills to the sender's own seat.